**One client wrapper for Messages and Managed Agents: same thinking default?**

*I'm writing a shared helper that calls Claude both ways. Can I assume reasoning behaves identically out of the box?*

Not quite. Adaptive thinking, where Claude decides per request whether to reason and for how long, is always on in Managed Agents. The Messages API has it on by default, but some models answer without thinking unless asked. For those, set `thinking` to `{"type": "adaptive"}`. That setting works on models that think by default as well as on models that think only when asked, so your helper's Messages path can always send it. With the Python SDK:

```python
client = anthropic.Anthropic()

response = client.messages.create(
    model="claude-opus-5-6",
    max_tokens=16000,
    thinking={"type": "adaptive"},
    messages=[{"role": "user", "content": "Why does this date math fail?"}],
)
```